**Four choices when building on Claude Managed Agents in Ruby**

In Claude Managed Agents, an *agent* is a persistent object that holds configuration, and a *session* is a run that refers to an existing agent. The choices below apply to the `anthropic` Ruby gem.

**1. Should agents and environments be defined in files or in code?**
Choose files by default. The recommended approach is to keep agent and environment definitions under version control and sync them with the `ant apply` CLI command. Under that arrangement the CLI owns the control plane, meaning create and update operations, and your application owns the data plane, meaning sessions started with a stored agent ID. Call `client.beta.agents.create` or `client.beta.environments.create` from Ruby when you must provision programmatically.

**2. Does a setting belong on the agent or on one session?**
`model`, `system_` and `tools` are set on the agent object. If a single session needs different values, pass the `agent_with_overrides` form of the `agent` parameter. The override applies to that session only.

**3. How should the session name its agent?**
`client.beta.sessions.create` accepts two plain reference forms:

```ruby
agent: agent.id

agent: {type: "agent", id: agent.id, version: agent.version}
```

The first passes the ID alone. The second is a typed hash that also states a version, so your code needs the version number as well as the ID.

**4. Where should the client's credentials come from?**
Start with `Anthropic::Client.new` and no arguments, which resolves credentials from the environment. Reserve `Anthropic::Client.new(api_key: "your-api-key")` for the case where a particular key must be injected, and do not hardcode the real key.